**Q: Which Go SDK versions do I need for Claude Opus 4.6, adaptive thinking, fast mode and the thinking display setting? I assumed they all shipped together.**

Only the first two did. In the Anthropic Go SDK (anthropic-sdk-go), the sequence was:

- Version 1.21.0 (2026-02-05) released Claude Opus 4.6 and adaptive thinking.
- Version 1.22.0 (2026-02-07) enabled fast mode in `claude-opus-4-6`.
- Version 1.27.0 (2026-03-16) made the thinking display setting generally available.

A project pinned at 1.21.0 has Claude Opus 4.6 with adaptive thinking, but it predates fast mode by one release. Version 1.27.0 is the earliest one that includes all three releases.